**Passing `thinking` to `client.messages.create`**

The `thinking` argument of `client.messages.create` in the Claude Python SDK, set to `{"type": "adaptive"}`, requests a Messages API response in which Claude can reason before answering. That reasoning counts toward `max_tokens`, so the limit has to accommodate the thinking and the answer together.

```python
client = anthropic.Anthropic()

response = client.messages.create(
    model="claude-opus-5-6",
    max_tokens=16000,
    thinking={"type": "adaptive"},
    messages=[{"role": "user", "content": "Compare these two refund policies: ..."}],
)
```